Seven actions separate browser automation from computer use (general desktop control) in Anthropic's quickstarts. Going to a URL, reading the DOM tree, extracting page text, searching for text, setting a form value, scrolling an element into view and running JavaScript correspond to `navigate`, `read_page`, `get_page_text`, `find`, `form_input`, `scroll_to` and `execute_js`. Computer use lacks them, while the Browser Automation Demo (`browser-use-demo` in claude-quickstarts) includes them all.